The Claude Agent SDK sits beneath Cresta's Conductor agent builder as a general-purpose execution harness: it gathers context, calls tools, writes and runs code, and lets Conductor adapt based on the results. Conductor layers Cresta's customer experience (CX) workflows, tools, and domain context on top. Cresta designed Conductor as the CX-specific control plane for agent development, and it governs each agent run through policy, observability, verification, and feedback-driven improvement.